**Q: Could someone paste a full curl command for making a service account an admin of a workspace? I learn best from an example I can copy.**

This command calls the Claude API's Create Service Account Workspace Member endpoint and assigns the `workspace_admin` role:

```bash
curl https://api.anthropic.com/v1/organizations/workspaces/$WORKSPACE_ID/service_accounts \
    -H 'Content-Type: application/json' \
    -H 'anthropic-version: 2026-10-21' \
    -H "Authorization: Bearer $ANTHROPIC_API_KEY" \
    -d '{
          "service_account_id": "svac_01SDCCSbTxrXDpWc1phhtcfK",
          "workspace_role": "workspace_admin"
        }'
```

Set `WORKSPACE_ID` to your workspace's ID and replace the service account ID with your own. Despite the variable name `ANTHROPIC_API_KEY`, the bearer token must be an OAuth access token with the `org:admin` scope, obtained from `ant auth login --scope org:admin` or a workload identity federation rule. Admin API keys are not accepted. The `anthropic-version` header is optional.